The one-block limit of Claude API on-demand compaction (beta `compact-2026-09-04`) allows a request to hold a single `compaction` block at most. A request with more than one returns a 400. Position is fixed as well. After adoption, the request that first swaps the summarized messages for the block, every later request continues to begin with that block.

```text
valid:   [compaction block] [kept turns] [new turns]
400:     [compaction block] [compaction block] [kept turns]
```